Why would tool calls still run in sequence after you raised the concurrency limit on a self-hosted Claude Managed Agents worker (beta)? Calls that belong to the same session thread stay sequential unless the session has async tools. With async tools, only calls to the same built-in tool wait for each other, and for this purpose `edit` and `write` form a single tool. These rules govern any value above 1 for the `EnvironmentWorker` option `max_concurrent_calls` in Python, `maxConcurrentCalls` in TypeScript and `MaxConcurrentCalls` in Go.